`sandbox.credentials` is the setting in `~/.claude/settings.json` where you deny Claude Code's sandboxed Bash commands access to individual files, folders, and environment variables. Claude Code v2.1.341 and later hide common credential locations by default, but that protection has limits. Sandboxed commands can read your other credential files, and they can see secrets that you exported as environment variables. Add a deny entry for each one you want to protect:

```json
{"sandbox": {"credentials": {"envVars": [{"name": "GITHUB_TOKEN", "mode": "deny"}]}}}
```